# Decision Guide: Choosing a Recordings Endpoint in the Zoom Contact Center API

The Zoom Contact Center API lists and deletes recordings through three families of paths, documented in the partner-built Zoom plugin (anthropics/knowledge-work-plugins). The identifier in hand decides which path fits. Names in parentheses are operation IDs, and paths are relative to `https://api.zoom.us/v2`.

**No identifier.** Call GET `/contact_center/recordings` (`listRecordings`) to list recordings.

**A recording ID.** DELETE `/contact_center/recordings/{recordingId}` (`deleteRecording`) deletes that one recording.

**An engagement ID.** Use `/contact_center/engagements/{engagementId}/recordings`. GET (`listEngagementRecordings`) lists the engagement's recordings, and DELETE (`deleteEngagementRecordings`) deletes engagement recordings.

**A queue ID.** Use `/contact_center/queues/{queueId}/recordings`. GET (`listQueueRecordings`) lists the queue's recordings, and DELETE (`deleteQueueRecordings`) deletes queue recordings. These two operations are filed under the Queues tag, while the other four appear under Recordings.

**A queue in mind, but not yet located.** GET `/contact_center/queues` (`listQueues`) lists queues, and GET `/contact_center/queues/{queueId}` (`getAQueue`) reads one. The same paths manage the queue itself: POST on the collection (`queueCreate`) creates a queue, and PATCH on the item path (`queueUpdate`) updates it.

Two DELETE calls differ by one path segment and act on different things:

```
DELETE /contact_center/queues/{queueId}/recordings
DELETE /contact_center/queues/{queueId}
```

The first is `deleteQueueRecordings` and targets the queue's recordings. The second is `queueDelete` and deletes the queue.